Dolly's platform for UK teachers does more than grade. Claude-powered agents research a topic before generating an assignment and provide their sources for verification. Teachers can create differentiated materials, meaning materials suited to various ability levels, in minutes instead of hours. The system also maintains real-time student reports that are based on AI-analyzed performance data, as Anthropic's Dolly case study describes.